**Is defining my own tools an unusual, advanced path in the Claude API? I figured most people stick to the ones Anthropic ships.**

It's the other way round. User-defined tools are the most common case: the vast majority of tool-use traffic consists of user-defined tools calling into application-specific logic. A function that books a meeting room in your office system or checks a loyalty balance is exactly that sort of logic.

With a user-defined tool, three jobs are yours. You write the schema that describes the tool, you run the code when Claude calls it, and you return the results. These tools are client-executed, meaning that the operation runs in your application rather than on Anthropic's servers.